**Looking up and editing organization users with the Anthropic Python SDK**

To see who is in an organization, a GET on /v1/organizations/users produces a `SyncPage[BetaOrganizationUser]`. A single person is addressed at /v1/organizations/users/{user_id}, where GET fetches the record and POST edits it, with `BetaOrganizationUser` as the result in both cases. The Anthropic Python SDK wraps these requests as `list`, `retrieve` and `update` on its beta resource `client.beta.organization.users`.

```python
# client: an Anthropic Python SDK client; params: request parameters
users = client.beta.organization.users
page = users.list()
user = users.retrieve(user_id)
user = users.update(user_id, **params)
```